**Q: TypeScript Agent SDK, custom tool. One argument should accept only three strings. How?**

Declare that field with `z.enum()` in the Zod schema that you pass to `tool()` in the TypeScript Claude Agent SDK. A unit converter can limit `unit_type` to `length`, `temperature` or `weight`, while its open-ended fields use `z.string()` or `z.number()`:

```typescript
import { z } from "zod";

const schema = {
  unit_type: z.enum(["length", "temperature", "weight"]).describe("Category of unit"),
  from_unit: z
    .string()
    .describe("Unit to convert from, e.g. kilometers, fahrenheit, pounds"),
  to_unit: z.string().describe("Unit to convert to"),
  value: z.number().describe("Value to convert")
};
```

Chain `.describe()` onto any field to give it a description that Claude sees. The Python SDK differs here: its simple dict schema doesn't support enums, so a Python `@tool` needs a full JSON Schema dict with an `"enum"` constraint.